**Removing WebFetch's 10-second connection limit**

Claude Code's WebFetch tool has a 10-second connection limit that can be lifted on v2.1.359 or later. It is removed when you set a value for the environment variable `CLAUDE_CODE_WEBFETCH_SILENCE_MS`, whose main job is to bound, in milliseconds, how long WebFetch tolerates receiving no data.

```bash
export CLAUDE_CODE_WEBFETCH_SILENCE_MS="40000"
```

The number you choose also becomes the silence limit, so this example lets WebFetch wait up to 40 seconds for data. Choosing `0` or a number over `60000` still leaves a possible timeout after 60 silent seconds.